`"oversized_image": "error"` on an image is evaluated early when a Claude API request uses server-side fallback (beta). With a `fallbacks` list, the image is checked up front against each listed model, and the target size given in the error fits all of those models. Default routing, selected with `"default"`, handles it differently: a model that would resize the image is dropped.